**Briefing: "Beyond the basics with Claude Code," a Code with Claude session**

"Beyond the basics with Claude Code" is a session in Anthropic's Code with Claude program, listed on claude.com at `https://claude.com/code-with-claude/session/tyo-beyond-the-basics-with-claude-code`. Its description draws a line between two levels of working with Claude Code. On one side is basic use, and on the other is what the description calls "real leverage." The session's subject is the set of mechanics that, by that account, separates the two.

Four mechanics are named, in this order:

1. **CLAUDE.md.** The wording is "CLAUDE.md done well," which puts the emphasis on the quality of the file.
2. **MCP.** This topic is framed as "wiring tools in with MCP," so MCP appears as the means of connecting tools to Claude Code.
3. **Skills.** The session treats skills as a way of "packaging team knowledge."
4. **Auto mode.** The last item is "using auto mode safely," and it is the only one of the four that carries an explicit safety condition.

The claim that these four mechanics mark the difference between basic use and real leverage belongs to the session's own description. In full, that description reads: "The mechanics that separate basic Claude Code use from real leverage: CLAUDE.md done well, wiring tools in with MCP, packaging team knowledge as skills, and using auto mode safely."